**`tools.custom`**

A `tools.custom` entry defines a custom tool on `anthropic_beta_bedrock_agent`, the Anthropic Terraform provider's resource for a Managed Agents agent on Amazon Bedrock. The entry has four attributes, and the schema marks all of them optional: `description`, `input_schema`, `name` and `permission_policy`. The first three are strings, and the last is a nested attribute.

```terraform
tools = [{
  custom = {
    name              = "lookup_order"
    description       = "Looks up an order by its number."
    input_schema      = "{\"type\": \"object\"}"
    permission_policy = { always_allow = {} }
  }
}]
```